**Q: Cowork cloud sessions seat sec-default by default. Under what conditions does that default end?**

A Cowork cloud session that asks its organization for its managed settings seats sec-default, Claude Code's built-in security mod for organizations, by default. That default ends once all four of these conditions hold:

- Anthropic's settings route has answered that nothing is set.
- The server has named a Free, Pro or Max plan for the launch's login.
- That login's organization is the one the host launched the session for.
- The host's plan variable agrees or is absent.

At that point it is known that nothing seats sec-default, as in the terminal. The removal is not permanent: a policy served later brings sec-default back.